**First Round Versus Final Round in the process-letter Skill**

The process-letter skill, in the Investment Banking plugin of Anthropic's anthropics/financial-services repository, asks buyers for different things at the two bidding stages of a sell-side M&A process. The first round collects an indication of interest (IOI). The final bid or second round letter adds requirements beyond the IOI.

| Topic | IOI | Final bid letter adds |
|---|---|---|
| Financing | Financing sources and certainty | Committed financing letters are required |
| Diligence | The buyer's key due diligence requirements | The confirmatory diligence that is expected |
| Typical deadline | 2-3 weeks | 3-4 weeks |

The skill describes both deadlines as typical and says they should be firm but reasonable.

An IOI should also give a proposed valuation range expressed as enterprise value, the form of consideration (cash, stock, earnout, rollover), an indicative timeline to close, any conditions or contingencies, and a short description of the buyer with its strategic rationale.

Several further items are added at the final round. The letter provides the draft purchase agreement (SPA/APA) and requests a markup, and it sets out the duration and conditions of any exclusivity period. Regulatory analysis covers antitrust filing requirements and their timeline. Key personnel terms cover employment agreements, compensation and rollover equity. The letter clarifies what is binding and what is non-binding at this stage, and it explains how bids will be evaluated: price, certainty, speed and fit.